**Q: So Chainguard's fix advice covers only our open source dependencies, since open source is their specialty?**

The coverage is wider than that. Chainguard's remediation recommendations address both first-party code, meaning the code your own team wrote, and open source dependencies. They are also custom: the Claude Marketplace listing describes them as "Fixes written for your code." Chainguard builds them for the reproducible vulnerabilities that Mythos finds while hunting in a live build of your application with Chainguard's harness. In Chainguard's words, the recommendations give teams "a path to secure code, not a list of risks."